How many events did each turn produce, and what message did they add up to? TypeScript code can answer both from the object that Claude's beta tool runner yields per iteration once `client.beta.messages.toolRunner` has been called with `stream: true`. That object is a `BetaMessageStream`. Read its events with an inner `for await`, and await `finalMessage()` for the accumulated message.

```typescript
for await (const messageStream of runner) {
  let count = 0;
  for await (const event of messageStream) {
    count++;
  }
  console.log(count, await messageStream.finalMessage());
}
```